**Why SEP-2243 preferred `=?base64?...?=`**

The `=?base64?...?=` sentinel marks a Base64-encoded value inside an `Mcp-Param-{Name}` header, the header that mirrors a tool parameter on the Model Context Protocol (MCP) Streamable HTTP transport. SEP-2243, a proposal created 2026-02-04 and now Final, preferred it for two reasons: each parameter keeps a single header name, and plain ASCII values stay human-readable, so intermediaries can route on them without decoding. The approach has two costs. Every reader must check for the prefix, and the marker could theoretically collide with a literal value. The SEP judged that collision risk negligible.